Approving every browser action one by one stopped being required when Anthropic moved its Chrome product out of beta. From that release, Claude could act in the browser on its own, with each action first validated by a safety classifier before being carried out. The release that brought this change was the general availability launch of Claude in Chrome.